A startup selling an interactive fiction app keeps a spreadsheet of cost per scene. Its requests go to `claude-fable-5-2`, with `claude-opus-4-8` set to take over when the first model declines. The founder asks how to price a scene in which the first model wrote a few paragraphs, stopped, and the second one finished.

That arrangement is the Claude API's server-side refusal fallback, a beta feature set with the `fallbacks` parameter, which re-runs a declined request on another model in the same call. Billing has two parts in this case. The mid-stream decline, meaning one that occurs after output has begun, is billed at normal rates. The rescue is billed at the fallback model's own rates, here those of Claude Opus 4.8, and cache repricing is applied automatically. A decline before any output is covered separately in Anthropic's documentation, under "How refusals are billed".